Being asked by Claude Code to approve a search of some directory is no evidence that the directory is really there. For a location outside the session's working directories, the read-permission check runs even when nothing exists at that `path`, because the permission decision comes before any existence check. This ordering applies to both the Glob tool and the Grep tool.